**I assumed `DELETE /data_requests/requests/{requestId}` in the Zoom Accounts API is what deletes the data. Is that right?**

No. That call cancels a data deletion request, and its operation ID, `CancelDataRequest`, says as much. The deletion request itself is created with `POST /data_requests/requests`. The same per-request path has a second use: `GET /data_requests/requests/{requestId}` lists the downloadable files for an export data request, with the operation ID `GetDownloadableFilesforDataRequest`. So on this path `DELETE` concerns deletion requests and `GET` concerns export requests. Both operations appear under the Data Requests tag in the Accounts reference of the Zoom plugin's rest-api skill (Anthropic's knowledge-work-plugins repository), relative to the base URL `https://api.zoom.us/v2`.